The recorded SEP vote in the Model Context Protocol (MCP) project runs for seven calendar days in the maintainer Discord server. Under SEP-3398, accepted 2026-10-14, the named maintainer sponsor opens it after the proposal is presented and links the voting record from the SEP PR. The record names the proposal revision under vote, the closing time, and the eligible voters. Eligibility covers the current Core Maintainer group, Lead Maintainers included and emeritus members excluded, as recorded when voting opens.